**`BetaManagedAgentsMemoryPathConflictErrorObject`**

`BetaManagedAgentsMemoryPathConflictErrorObject`, with type `"memory_path_conflict_error"`, is an error in the beta Memories API for Claude Managed Agents memory stores. It is returned with HTTP status 409 when a memory is created or renamed and the path given is already used by another memory or overlaps another memory's path. Two paths overlap when one is an ancestor of the other, as `/notes` is of `/notes/todo.md`.